**When the Claude API itself has trouble**

An Anthropic service issue (status 500) and a temporary overload (status 529) both land at or above 500, and each Anthropic SDK groups such responses under one class that suits a retry branch. C# code catches `Anthropic5xxException`. PHP and Java code catches `InternalServerException`. For Ruby, TypeScript and Python the name to write in the clause is `InternalServerError`.